**Decision guide: framing the start of a science plan in `k12-lesson-plan-creation`**

Anthropic's `k12-lesson-plan-creation` skill, published in the anthropics/k12-teacher-skills repository, settles several choices near the top of a science lesson plan.

**Has the teacher said where the lesson sits in a unit?**

- If so, the 2–3 sentence "Unit storyline context" section places it, stating what students figured out last time and how today advances the explanation.
- If not, the lesson is written to stand alone and is connected by concept, naming the ideas it builds on and those it pairs with. Schools sequence topics in their own way, so a position guessed from the standards' canonical order fits only the schools that follow that order.

**Did the teacher supply the anchoring phenomenon?**

"At a glance" shows its title or a brief description, or a [suggested] flag. The same section carries the standard word for word in a `special` callout, a plainly named materials list and a one-line arc of phases with minutes.

**Which minutes go into the arc for grades 9–12?**

| Phase | Minutes |
|---|---|
| Launch Phenomenon | 5–10 |
| Investigation | 20–25 |
| Scientific Argumentation | 15 |
| Explanation/Modeling | 15 |
| Science-Society Connection | 5 |
| Formative Check | none stated |

**What makes a suitable launch for grades 9–12?**

The phenomenon should be observable, complex, and socially or scientifically relevant. Students independently write an initial mechanistic explanation, and the skill regards the silence during that writing as productive. The teacher posts the unit driving question and links the lesson to the unit's developing explanatory model by asking what piece of the big puzzle it investigates.